**Adding error handling around Claude compaction. At which call should I expect trouble if kept thinking has gone invalid?**

Watch two calls. The main one is the first later request that sends the kept thinking, meaning thinking blocks in turns after the compaction block. When a preserved-thinking condition is broken, the Claude API still accepts the block, and the thinking is what fails. The second is the compaction request itself: it runs the prefix check (the comparison of thinking against the conversation that produced it) on the thinking blocks it carries, so changed `system` or `tools`, or an edited message, can fail it. What happens then is governed by `thinking.block_binding.prefix_mismatch_behavior`, which needs the `thinking-binding-controls-2026-08-01` beta header. This covers preserved-thinking models such as `claude-opus-5-5` using the `compact-2026-09-04` beta.